**Q: Going through Claude Code safety events, I can't place four categories: `safety_check`, `static_analysis`, `sandbox_override`, `other`. What are they, and which field explains each?**

These are `category` values on the OpenTelemetry event `claude_code.safety_event`:

- `"safety_check"` is a built-in safety check, such as for Read, Edit, or Write outside your working directories. The detail is in `circuit_breaker`.
- `"static_analysis"` concerns how a Bash or Monitor command is written, such as one too complex to analyze.
- `"sandbox_override"` is the prompt to run a command outside the sandbox.
- `"other"` is a refusal that no other value describes.

The last three put their detail in `reason_code`; `"bashMiss:too-complex"` is one possible value. All four describe events from Claude Code v2.1.307 through v2.1.311, since v2.1.312 and later don't send the event.